**Q: What is glean_run? The name tells me nothing.**

`glean_run` is one of the six skills in the Glean plugin for Claude, and its job is to discover and run Glean skills for enterprise app tasks. It therefore does two things: it finds Glean skills, and it executes them. The plugin's other five skills (`catch-up`, `code-owners`, `codebase-context`, `find-examples` and `find-expert`) each serve one named purpose, such as finding a code owner or catching up after time away. Note the spelling, because `glean_run` uses an underscore while the other five names use hyphens.